Research on the account plus every attendee is what a rep's meeting prep should contain when the meeting is with a large account that has high ARR, meaning annual recurring revenue. Accounts of this kind are called strategic, and they are set at Full research depth, stated as "Full — account + all attendees". The rule comes from the briefing guide that directs Claude in the weekly-prep-brief skill of the partner-built Common Room plugin.